Elena leads a small team and asked Claude Code in VS Code to outline a database migration before touching anything. She closed the tab holding the outline while checking other files. Now she wants it back so she can leave remarks on two steps before giving the go-ahead.

The plan title is the way back. Claude Code 2.1.336 changed the plan title in the VS Code extension's new look so that it brings back the plan tab. Comments come with it while the plan waits for approval.

That condition matters for Elena's timing: the change states comments for the period when the plan is still waiting, so she should use the plan title, reopen the plan tab and write her remarks before she approves. The behavior is described for the new look, which the Claude Code changelog distinguishes from the old look.